# Postmortem: the citation loop that crashed on an uncited block (Claude API, C# SDK)

**Summary.** A C# console tool asked `claude-opus-5-6` a question about a short text and printed the answer with its citations. It stopped with a null reference inside the inner loop.

**Request side.** The first suspicion was that citations had never been switched on. In the Anthropic C# SDK that switch lives on each document, so the team checked the block, and it was correct. `PlainTextSource` received the text through its constructor, and the document had a title and the setting.

```csharp
new DocumentBlockParam
{
    Source = new PlainTextSource("The grass is green. The sky is blue."),
    Title = "My Document",
    Citations = new CitationsConfigParam { Enabled = true },
},
```

**Cause.** The reading code iterated `text.Citations` directly. `TextBlock.Citations` is null whenever a block cites nothing, and the loop made no allowance for that.

**Fix.** The loop now skips blocks that aren't text, prints the text, and falls back to an empty collection with `?? []`.

```csharp
foreach (var block in response.Content)
{
    if (!block.TryPickText(out var text)) continue;
    Console.WriteLine(text.Text);

    foreach (var citation in text.Citations ?? [])
    {
        switch (citation.Value)
        {
            case CitationCharLocation c:
                Console.WriteLine($"{c.CitedText} (chars {c.StartCharIndex}-{c.EndCharIndex})");
                break;
        }
    }
}
```

**Note for maintainers.** Each `citation` is a `TextCitation`, a union that wraps one of several location types. The fix unwraps it by pattern matching on `.Value`. Calling `TryPickCitationCharLocation` on it is the other supported route. Any document added later that should be citable needs its own `Citations` setting.